**My AWS profile already has a region in it. Now that `anthropic` 1.x for Python insists on a Bedrock region, must I repeat it in `aws_region=`?**

There is no need to. In 1.x, the `aws_profile` that you give to `AnthropicBedrock` or `AsyncAnthropicBedrock` is honoured for region lookup, so a profile with a configured region meets the requirement and construction succeeds.

Keep the precedence in mind, because the profile is consulted last. An `aws_region=` argument comes first, and `AWS_REGION` / `AWS_DEFAULT_REGION` come second. If one of those variables is set where your code runs, its value is used ahead of the profile's region. When no source provides a region at all, the client raises `ValueError`.